**One raised exception, three assignments**

If a desktop handler raises while your Python code works through computer use calls (`computer_toolset_20260801`) from the Claude API, the loop catches it and carries on. The error text goes to Claude, the result is flagged, and a boolean that began as `False` flips so that later calls receive `NOT_EXECUTED`, a constant holding "Not executed: an earlier computer action in this turn failed."

```python
if failed:
    result["content"] = NOT_EXECUTED
    result["is_error"] = True
else:
    try:
        result["content"] = handle_computer_action(block.name, block.input)
    except Exception as err:
        result["content"] = f"Error: {err}"
        result["is_error"] = True
        failed = True
```

This logic is the core of `process_tool_calls(response: Message) -> list[ToolResultBlockParam]`.